**Could you paste a complete TypeScript call that keeps my system prompt in Claude's cache for a full hour? I learn best from working code.**

Write `system` as an array holding one text block, and give that block a `cache_control` with `ttl: "1h"`:

```typescript
import Anthropic from "@anthropic-ai/sdk";

const client = new Anthropic();

const response = await client.messages.create({
  model: "claude-opus-5-6",
  max_tokens: 16000,
  system: [
    {
      type: "text",
      text: "You are an expert on this large document...",
      cache_control: { type: "ephemeral", ttl: "1h" },
    },
  ],
  messages: [{ role: "user", content: "Summarize the key points" }],
});
```

This is manual prompt caching in the Claude API, where the marker lives on a specific block. Drop the `ttl` field and the entry falls back to the 5-minute default. Keep the system text byte-for-byte identical between calls, because the cache matches on the prefix.